**Q: For rep and warranty survival, the integration tracker in the corporate-legal plugin just plugs in one standard period, doesn't it?**

It does not. The integration-management skill in Anthropic's claude-for-legal repository, which tracks post-closing M&A work for the corporate-legal plugin, instructs Claude on this point with the words "Do not assume a default." Its reasoning is that general, fundamental and tax representations in a purchase agreement typically survive for different lengths of time. So when the tracker is initialized with `--init`, Claude is told to pull the specific survival periods from the purchase agreement, taking each one that the agreement defines and recording them separately rather than collapsing them into a single figure.